**`client_assertion()` and the refresh request body**

`client_assertion()` reads the JWT that authenticates your app to `auth.claude.com` from the file named by `CLIENT_ASSERTION_FILE`. Anthropic's Python sample for Linked billing (Claude Platform OAuth, beta) calls it each time it builds a refresh request, before saving the hold on the stored tokens. Its result fills one of five JSON fields, alongside the grant type, the stored refresh token, the app's client ID and the JWT-bearer URN.

```python
def client_assertion() -> str:
    return Path(os.environ["CLIENT_ASSERTION_FILE"]).read_text().strip()

request = {
    "grant_type": "refresh_token",
    "refresh_token": tokens.refresh_token,
    "client_id": CLIENT_ID,
    "client_assertion_type": JWT_BEARER,
    "client_assertion": client_assertion(),
}
```